# Code review: summarizing Claude Code revocations in Python

This plain Python function labels `claude_code_credential_revoked` activities fetched from the Claude Compliance API (`GET /v1/compliance/activities`).

```python
def describe(a, names_by_email):
    if a.get("user_id"):
        return "user " + names_by_email[a["user_id"]]
    if a.get("runner_id"):
        return "runner " + a["runner_id"]
    return "one " + a["credential_type"] + " revoked"
```

**1. The user lookup uses the wrong key.** `user_id` never holds an email. It carries the tagged account ID, such as "user_01HX...", because the revocation API accepts no other form. Key the table by account ID, which also matches account identifiers in other activities. The field means that every credential minted for that user was targeted.

**2. Three subjects are missing.** Besides `runner_id` ("ccrunner_..."), a revocation can target everything delegated from a pool (`runner_pool_id`, "ccpool_...") or from a session (`session_id`, "cse_..."), or every session created by an agent identity (`agent_id`, "cagt_...").

**3. "One" understates the effect.** A revoked runner pool key takes with it all runner tokens and session tokens delegated from it.

**4. The fallback trusts `credential_type` too much.** For a revocation submitted as a pasted credential, the kind is best-effort and can be wrong. The revocation and the recorded `jti` are unaffected, so lead with `jti`.

```python
def describe(a, names_by_account_id):
    if a.get("user_id"):
        return "user " + names_by_account_id.get(a["user_id"], a["user_id"])
    for f in ("runner_id", "runner_pool_id", "session_id", "agent_id",
              "jti", "delegating_jti"):
        if a.get(f):
            return f"{f}={a[f]} (target kind: {a['credential_type']})"
    return "target kind: " + a["credential_type"]
```